**Q: Where do I set things like codec and resolution in Zoom RTMS, and which connection gives me the actual audio and video?**

Both happen on the media WebSocket, Phase 2 of the RTMS design and its data plane. As the Zoom plugin's RTMS architecture reference in anthropics/knowledge-work-plugins describes it, this socket carries the real content: audio, video, transcript, chat and screen share data. It has three responsibilities. Media configuration sets audio and video parameters such as codec, resolution and fps. Media streaming is where your server receives binary media data. Heartbeats, msg_type 12 and 13, keep the connection alive. Authentication and session control belong to the separate signaling WebSocket.